Summarizing a long list of linked articles, with one request per link in the user message, is work that can be submitted to Claude as a batch. Each request needs a way to read its page, and batch requests are allowed to carry one: the Message Batches API supports the web fetch tool, so a `web_fetch` tool can be included in them.